The configuration of an MCP tunnel in Claude Enterprise consists of proxy settings and chart values. Both apply to the tunnel stack, the set of components that an organization deploys on Kubernetes with Helm or on a Linux host with Docker Compose. The stack includes `tunnel-client` (the tunnel client), `setup` (the setup component) and `mcp-proxy` (the stack's own proxy, which connects to the organization's MCP servers as configured in its routes).